# Reference table: removed or renamed in Claude Desktop v4.16336.0

Habits formed on earlier versions of Claude Desktop may point to controls that the release of 2026-11-03 dropped. Rows marked 3P apply to third-party deployments, where the app runs on an organization's own provider setup.

| Earlier behavior | What the release did | What to do |
|---|---|---|
| The diagnostic report had a Send to Anthropic button (3P). | The button was removed. | Export the report to a file from Help > Troubleshooting > Generate Diagnostic Report, and share the file. |
| A project's page under Unified Claude had a Chat and Cowork switch (3P). | The switch was removed. | Send the message. It starts a Cowork task, or a chat where the computer can't run Cowork. |
| Help > Troubleshooting offered Delete Cowork VM Sessions and Restart. | The command was renamed. | Look for Delete Cowork Data and Restart. |
| Making a worktree for a Code session ran git's `post-checkout` hook. | Claude Desktop stopped running it, and Claude Code's own worktrees run none either. | Name ignored files such as `.env` in `.worktreeinclude` to have them copied. |
| Claude could list and start shortcuts saved in the Claude in Chrome extension. | Those tools were removed. | Stop asking Claude in the desktop app to run them. |

Two details qualify the table. Commits in a worktree still trigger `pre-commit` and other hooks, so only the hook at worktree creation went away. Reset App Data kept its name but gained an effect: where its confirmation dialog says so, it deletes the signed-in account's Cowork tasks from Anthropic servers before it resets. Read that dialog before confirming.